Creating a Claude Managed Agents agent hands back an ID and a version number, and a plain PHP array can carry both into a new session. Those two values go under the keys `'id'` and `'version'`, and a third key, `'type'`, holds the literal `'agent'`. With the Anthropic PHP SDK at 1.0.0 or later, that three-key array is passed as the `agent:` argument of `$client->beta->sessions->create()`.

```php
$agentRef = ['type' => 'agent', 'id' => $agent->id, 'version' => $agent->version];

$session = $client->beta->sessions->create(
    agent: $agentRef,
    environmentID: $environment->id,
    asyncTools: ['type' => 'enabled'],
    title: 'Auth review',
);
```